Sanjay, a release manager, installs one plugin in Claude Code and sees two more named in the success message. A week later, on another machine, he tries to enable that plugin and gets a failure.

Both results come from plugin dependencies. A Claude Code plugin can declare other plugins that it depends on, and Claude Code acts on them too:

* **Installing** the plugin from a marketplace also installs and enables its declared dependencies at the same scope. The success message lists them, which explains the two extra names.
* **Enabling** the plugin also enables dependencies that are installed but disabled. If a declared dependency isn't installed, the enable fails, and the message says to install it first.

Enabling doesn't install what is missing. On the second machine, Sanjay installs the missing dependency first, then enables the plugin again.